Students on a piano-practice coach built with Claude Sonnet 5.5 sometimes reply at once and sometimes go play a piece several times first. The developer kept the shorter storage option because its price looked lower.

That option is the 5-minute prompt cache duration on the Claude API. Its writes cost less than those of the 1-hour duration, but an expired entry has to be written again, so the winner depends on the share of turns that follow a long pause. On Anthropic's 20-issue triage job with Claude Sonnet 5.5, the 5-minute setting averaged 19% less than the 1-hour setting with no pauses. With 5% of turns paused it averaged 5% more, which is within run-to-run variation. With 10% paused it averaged 54% more. The developer should count the gaps longer than 5 minutes in the request logs; at one turn in ten, 1 hour beat 5 minutes clearly.